For drafting and sending messages through a live interface in a Claude chat, the connector is Slack. Design work has two options: Canva creates and edits designs, while Figma reviews and annotates them. Data work is served by Hex (data and notebooks) and Amplitude (analytics dashboards). Asana handles tasks and project boards, Box handles documents and files, and Clay handles contacts and outreach. All eight are interactive connectors, and Claude's Connectors Directory identifies connectors of this kind with an "Interactive" badge.